**Two trust checks for a pre-upgrade review**

A school-bus routing company lets staff sign in with Google and lets agents call a dispatch service that inspects their tokens. A reviewer asks whether upgrading self-hosted Claude Managed Agents from 0.17.0 or earlier could let the wrong party in.

It could, in two places. Google, like GitHub Actions, is an issuer that other organizations share. Unless the deployment limits who gets a role, strangers might be able to sign in, or the server might not start.

The dispatch service is the second gap. It verifies agent tokens and rejects some with a deny rule on the `sub` claim. Its rules must be updated for the new claims; otherwise that deny rule lets tokens through.

Both jobs belong on the upgrade checklist: limit roles for the shared issuer, and update the token-verifying service's rules.